A Claude Enterprise rollout objective should name a single company-wide ambition, whatever the size of the company. The ambition should be specific about what success looks like and how the vision will be communicated to employees. Per-unit goals do not belong in it. Unit-level nuance enters later, through rollout phasing and through the audiences the company measures for.